Running agents on Amazon Bedrock involves a different endpoint, client, and setup from calling the Messages API on `bedrock-mantle`. The features missing from `bedrock-mantle` say nothing about what these agents lack, and the Messages API region table does not tell you where they can run. The offering in question is Claude Managed Agents, which is available on Amazon Bedrock and also has its own permission policy defaults there.